To refer to AWS storage in a request on Claude Platform on AWS, use the value that responses give as its `id`. This applies to External Storage, the buckets that an organization registers from its own cloud account through the Claude API's beta endpoints. An `estrg_` ID does not work for AWS storage there and is rejected with `invalid_storage_arn` (HTTP 400). The accepted `id` is the bucket ARN, built from the partition and the bucket name:

```
arn:<partition>:s3:::<bucket_name>
```